Where project context belongs depends on who it is for. Context the whole team shares goes in `./CLAUDE.md` at the project root, under git. Personal settings that should stay unshared go in the gitignored `./.claude.local.md`. Defaults for one user across every project live in `~/.claude/CLAUDE.md`. A monorepo module gets its own file at `./packages/*/CLAUDE.md`, and a feature or domain can have one in any nested subdirectory. These five file types are the ones listed by the claude-md-improver skill of the CLAUDE.md Management plugin in anthropics/claude-plugins-official.